`permission_error` (HTTP 403) is not the Claude API's answer to every lack of access. A request for a model that the organization cannot use normally returns 404 `not_found_error`. A beta header that the organization isn't enabled for returns 400 `invalid_request_error`, with the message ``Unexpected value(s) `<value>` for the `anthropic-beta` header.`` Error handling that treats only 403 as "no access" will overlook both of these cases.